**Q: I want to end one specific customer connection and leave any newer one alone. Revocation request or unlink endpoint?**

Use the revocation request, since only it can target a single connection. Linked billing (Claude Platform OAuth, a Beta Service) offers two back-end routes:

| Detail | Revocation request | Unlink endpoint |
| --- | --- | --- |
| Host | `auth.claude.com` | `api.anthropic.com` |
| Authentication | Your app's client authentication | Your operator service account |
| Beta header | None | `user-profiles-search-2026-08-30` |
| Ends | One connection, or all of your app's connections on a profile | All of your app's connections on a profile |

Send the revocation request with `connection_id` to end just that one. Sent with `user_profile_id`, it ends the same connections as the unlink endpoint, `POST /v1/user_profiles/{id}/unlink`.